**Postmortem: a class rename that changed a tool name (Anthropic Java SDK, beta Messages)**

*Summary.* A refactor renamed the tool class `UploadFile` to `S3Upload`. The class was registered with `addTool(S3Upload.class)` on the beta `MessageCreateParams` builder. Our dispatcher, the method that maps each tool call from Claude to Java code, then rejected every upload call.

*Cause.* The SDK derives the tool name from the class's simple name, turning camel case into lowercase snake case, and `toolUseBlock.name()` returns that derived name. The author updated the string comparison to `"s3_upload"`. An uppercase letter that follows a digit gets no underscore, so the real name was `s3upload`.

*Detection.* The dispatcher follows the same pattern as our weather tool, which throws on names it does not recognize:

```java
private static Object callTool(BetaToolUseBlock toolUseBlock) {
    if (!"get_weather".equals(toolUseBlock.name())) {
        throw new IllegalArgumentException("Unknown tool: " + toolUseBlock.name());
    }

    GetWeather tool = toolUseBlock.input(GetWeather.class);
    return tool != null ? tool.execute() : new Weather("unknown");
}
```

The exception message contained the actual name. The last line handles a separate case: if parsing returns `null`, a fallback result is returned.

*Rules we had misremembered.* Only two situations put an underscore before an uppercase letter:

| Position of the uppercase letter | Class | Tool name |
|---|---|---|
| After a lowercase letter | `ParseJSON` | `parse_json` |
| After an uppercase letter and before a lowercase one | `MyJSONParser` | `my_json_parser` |
| Anything else, such as after a digit (no underscore) | `S3Upload` | `s3upload` |

*Action.* We annotated the class with `@JsonTypeName("upload_file")`. The SDK uses that value exactly as written, so the tool name no longer depends on what the class is called.